**How to forecast a monthly bill for the Claude code execution tool**

**Step 1: Set aside the free traffic.** Find requests that include `web_search_20260209` or `web_fetch_20260209`, or a later version of either. Code execution calls in those requests cost nothing beyond standard input and output tokens, so leave them out of the time forecast.

**Step 2: Collect the time-billed traffic.** Code execution without those tools is billed by execution time, which is tracked apart from token usage. Execution time has a 5-minute minimum, so do not budget very short runs at their stopwatch length.

**Step 3: Include requests that carry files.** In time-billed traffic, a request with files incurs execution time even when the tool is never called, since the files are preloaded onto the container.

**Step 4: Subtract the allowance and multiply.** An organization receives 1,550 free hours each month. Time past that costs $0.05 USD per hour, per container.

| Billed container hours in the month | Hours over 1,550 | Charge |
| --- | --- | --- |
| 1,200 | 0 | $0 |
| 2,000 | 450 | $22.50 |
| 5,550 | 4,000 | $200 |

**Step 5: Monitor activity.** The API response reports code execution usage in `usage.server_tool_use.code_execution_requests`:

```json
{
  "usage": {
    "input_tokens": 105,
    "output_tokens": 239,
    "server_tool_use": {
      "code_execution_requests": 1
    }
  }
}
```

That field is a count of requests rather than a number of hours, so it does not replace the time figures from steps 2 and 3. Add token costs to the forecast as a separate line.